**Replaying captured requests beside live traffic**

A developer who wants to know whether a recorded conversation keeps its reasoning can replay its requests against the Claude API with enforcement turned on for those calls only. Other production requests continue as before. This works on models with preserved thinking, such as Sonnet 5.5 and later, because opting in to the check happens request by request, through the field whose values are `drop_block` and `error`. The replay tool sets that field; production code should not carry it before the application's edits to earlier turns have been repaired.